# The life of a spend limit increase request

In the Claude API, a member's request for a higher spend limit is an object of type `spend_limit_increase_request`, and the Approve Spend Limit Increase Request endpoint returns one. Its fields are `id`, `actor`, `created_at`, `period`, `resolution`, `resolved_at`, `resolved_by`, `spend_limit`, `spend_summary` and `status`. The `actor` is whoever submitted the request, and `status` holds `"pending"`, `"approved"` or `"denied"`.

How the request ended is recorded in `resolution`, which stays `null` for as long as the request is pending. Afterward it takes one of two forms.

The form with type `decision` covers every outcome other than automatic approval. An approve or deny call to the API produces it, as does an admin's action in claude.ai or an action by Anthropic. A `decision` can therefore accompany a denial as well as an approval, and `status` tells them apart.

The form with type `auto_approval` appears when the organization's auto-approval setting granted the request. The member's per-user limit for the request's `period` was raised by a fixed amount for the rest of that period. Three fields describe the raise: `amount` is the limit that was set, `increase_amount` is what was added to the limit that stopped the member, and `currency` is the ISO 4217 code for both. Each amount is a non-negative integer string in minor units.

Who approved or denied the request is recorded in `resolved_by`, which can be null. It identifies either a user within the organization or a scoped Admin API key acting on the organization's behalf. A user's `name` and `email_address` are null when the underlying account is unavailable or has been deleted, while `deleted` is true only in the second case.